A scrum master has noticed that generic advice never matches how her team sizes work or labels its stages, and she wants a customized Claude plugin to follow the team's own habits. In Anthropic's knowledge-work-plugins repository, the cowork-plugin-customizer skill calls these habits team conventions. Its reference file search-strategies.md lists query patterns for gathering organizational context during plugin customization, and it suggests two searches for this category:

```
"story points" OR "estimation"
"workflow" OR "ticket status"
```

The first line targets how the team estimates work, and the second targets how tickets move between states. The reference also says to look for engineering process docs. If her team has written a guide to its estimation scale or its ticket statuses, that is the type of document meant. Team conventions is one of three organization-value categories, beside workspace/project IDs and channel/team names.